**Walking a skill's folder tree over MCP**

Exploring nested folders on a Model Context Protocol (MCP) server happens one level at a time, because each listing shows only the immediate children. An item whose `mimeType` is `inode/directory` is a subdirectory, and looking inside it takes a separate request with its URI, written without a trailing slash. Long listings are paged with `cursor` / `nextCursor`. These rules belong to the Skills extension's `resources/directory/read` method, available only on servers that declare `directoryRead: true`.